**A colleague told me the Lovable plugin for Claude ships with a bunch of ready-made skills, a dozen or so. Is that right, and what do they actually cover?**

Your colleague is about right: the Lovable plugin for Claude includes 13 skills. They cover launch pages, a CRM filled with lookalike customers, and trackers for research and for hiring. Others give plain-language answers drawn from an app's live database, run a workspace security review, or ship root-cause fixes live. There are also skills that turn an idea, a spreadsheet or a Claude Design into a working app. According to the plugin's marketplace listing, every one of these skills asks before it spends credits and before it publishes.